Authentication on Claude Platform on AWS accepts either AWS credentials or API keys generated in the AWS Console; the keys don't come from the Claude Console. Organization membership is likewise managed on the AWS side, in AWS IAM, not in the Claude Console. The Anthropic SDK provides a separate client class for Claude Platform on AWS.